Choosing what happens after a research roadmap is left to the lawyer, who picks from a next-steps decision tree. Five branches are the defaults: draft the X, escalate, get more facts, watch and wait, something else. Claude is not bound to them and is instructed to tailor the options to the roadmap it has just written, following the `## Outputs` heading of the plugin's CLAUDE.md file. This closing step is specified in `research-start`, a skill of the legal-clinic plugin in Anthropic's claude-for-legal repository.